`data` and `next_page` are the two top-level fields of a successful (200) JSON response from Get Skill Usage, the Claude API endpoint at `/v1/organizations/analytics/skills`. The `data` field is an array of per-skill usage rows. The `next_page` field is an opaque cursor for the following page and is null once no more results remain. With the row shortened to one field, the shape is:

```json
{
  "data": [
    { "skill_name": "skill_name" }
  ],
  "next_page": "next_page"
}
```

The endpoint is available on a Claude Enterprise plan and requires a key with the `read:analytics` scope.